The competitive-brief skill belongs to the product-management plugin in Anthropic's GitHub repository anthropics/knowledge-work-plugins. It creates a competitive analysis brief covering either one or more competitors or a feature area. The skill's usage line is:

```
/competitive-brief $ARGUMENTS
```

Here `$ARGUMENTS` stands for whatever the user types after the command, and the skill's argument hint describes it as `<competitor or feature area>`.